**The `desc` key**

`desc` is the one required key of each variable's entry in an extraction schema for clinical-note-extract, Anthropic's skill in the anthropics/healthcare repository for structured extraction from clinical notes. It is a single line stating what counts as the variable, phrased in the note's own terms. The worker, which is the subagent that reads a note and extracts values from it, reads this line. An example entry:

```json
"test_date":   { "desc": "date the PFTs were performed", "check": {"kind": "date"} }
```